**Your job after a Claude stream changed models halfway**

An assistant turn that began on one model, was refused partway through streaming, and finished on another holds blocks from before the handover. Who omits them from the next request varies by language under the client-side refusal fallback middleware (beta). Python, TypeScript, and Ruby developers do it all by hand, since those SDKs strip just the `fallback` marker blocks. PHP developers get one piece of help from `RefusalFallbackMiddleware`: unanswered `tool_use` blocks are dropped, on streaming requests. Everything else in PHP still has to be left out by application code.